**Telling Claude.ai sharing changes apart in the activity feed**

When an organization changes whether Claude.ai chats can be shared by inviting addresses outside the organization, the Compliance API (`GET /v1/compliance/activities`) logs a settings update with a boolean or null before and after value:

```json
{
  "type": "claude_ai_chat_external_sharing_enabled",
  "current_value": false,
  "previous_value": true
}
```

A change to the chat sharing setting uses a different name, `claude_ai_chat_sharing_enabled`, and a change to integration sharing appears as `claude_ai_integration_sharing_enabled`. All three share the boolean shape shown above and sit among the `updates` of a `ClaudeOrganizationSettingsUpdated` activity.